**Q: If I close Claude Code's agent view, don't all my sessions die with it? I assumed they need the terminal open.**

They don't. A background session in agent view (the screen you get from `claude agents`) is a complete Claude Code conversation that keeps running with no terminal attached. You can open one, send a reply, and walk away whenever you like.

Closing agent view leaves the work in progress. The sessions continue while you're gone, and the next time you run `claude agents` they show up again in the table. A session you dispatch can therefore be started now and revisited later. Agent view is a research preview feature, so details of its interface may change.